**I'm a Function member and I also pay for Claude. Does Claude get linked to my lab data automatically, and is there anything in writing about how that data is handled?**

Nothing is linked automatically. Claude connects to Function only when you explicitly choose to enable the Function Health integration, which you do yourself under Settings > Connectors in Claude.ai or the Claude Desktop App by clicking "Connect" and logging in with your Function credentials. As for the written terms, Anthropic's Consumer Health Data Privacy Policy describes how Anthropic collects, uses, and protects your information. The Function Health connector is available to Claude Pro, Max, and Ultra users in the United States.